**Looking up a file's name and size from its ID**

An application holding a `file_id`, such as one returned after an Agent Skill generated a document in the Claude Messages API, may need to know what the file is called and how large it is. The Files API reports both as metadata: the name in `filename` and the byte count in `size_bytes`. In the Anthropic Python SDK:

```python
info = client.files.retrieve_metadata(file_id=file_id)
name = info.filename
size = info.size_bytes
```

The method that returns these fields is `client.files.retrieve_metadata`.